**Q: I want to review what a subagent comes back with during tasks in Claude Desktop on 3P. Since `PostToolUse` fires after a tool, I can hook the `Agent` tool and read the result, right?**

No, that won't give you the result. In tasks in Claude Desktop on 3P, a `PostToolUse` hook on the `Agent` tool gets the subagent's start, not its report. A script that expects to inspect the subagent's findings at that point won't have them. If you're deploying a hook that checks output, test it against this case before rolling it out, and don't rely on a `PostToolUse` hook on `Agent` to examine subagent reports in tasks.